**My client supports MCP Apps. What do I send so that a server knows this?**

In Model Context Protocol (MCP) revision `2026-07-28`, the MCP Apps extension has the identifier `io.modelcontextprotocol/ui`. A client advertises it inside `_meta`, under the `io.modelcontextprotocol/clientCapabilities` key, in the `extensions` map:

```json
{
  "_meta": {
    "io.modelcontextprotocol/clientCapabilities": {
      "extensions": {
        "io.modelcontextprotocol/ui": {
          "mimeTypes": ["text/html;profile=mcp-app"]
        }
      }
    }
  }
}
```

The object stored under the identifier holds the extension's settings, which in this example is a `mimeTypes` list containing `text/html;profile=mcp-app`. Notice that the identifier ends in `ui`, even though the extension's name is MCP Apps. Capabilities in this revision are per-request metadata, so there is no `initialize` handshake in which to declare them.